**Troubleshooting Claude Code: connection, start-up and clipboard problems (versions 2.1.331 and 2.1.332)**

*You are not sure whether the API is reachable.* Run `claude doctor`. Claude Code 2.1.331 (November 23, 2026) gave it an API connectivity section, which reports whether the API can be reached and shows the HTTP status or the error. When the test was skipped, it says why.

*A turn ends with "ZlibError fetching".* That raw text appeared when a proxy or gateway cut or damaged a compressed response. Version 2.1.332 (November 25, 2026) replaced it with an error in plain words. If your proxy cuts compressed responses off, the environment variable `CLAUDE_CODE_DISABLE_RESPONSE_COMPRESSION`, added in 2.1.331, asks for uncompressed model responses. At its release it was not yet advised for self-hosted runners or Remote Control.

*Every message in a long conversation fails with a 413, and so does `/compact`.* This happened behind a proxy or gateway with a request size limit. Version 2.1.332 improved recovery from that state, so check your installed version with `claude --version`.

*Claude Code does not start on Windows after an upgrade.* Look at managed settings in the registry. Version 2.1.331 changed start-up on such machines and warned that an `HKLM` policy outranks `managed-settings.json` and that a broken value can stop the start.

*Ctrl+V cannot read an image from the clipboard on Linux.* Read the message that appears: 2.1.332 improved it to name the package to install, either `wl-clipboard` or `xclip`.